**Decision guide: which `thinking` setting to send to which Claude model**

Claude can return thinking blocks in addition to text, and the `thinking` request parameter of the Claude API configures them. The correct value depends on the model, so start from the model name.

**Is it Claude Opus 5.6, Claude Sonnet 5.6 or Claude Opus 5.5?** Adaptive thinking is the only accepted setting. There is no way to switch it off with `disabled` or to cap it with `budget_tokens`, because either one returns a 400 error.

**Is it any Opus from 5 onward or any Sonnet from 5 onward?** You may send `thinking: {type: "adaptive"}` or drop the parameter. Omitting `thinking` on these models yields adaptive thinking.

**Is it Fable, Mythos 5/5.1/5.2, Opus 4.6 or later, or Sonnet 4.6 or later?** Send `thinking: {type: "adaptive"}`.

**Is it an older model?** Send `thinking: {type: "enabled", budget_tokens: N}`, where `N` is the token budget.

In the Python SDK, the setting is a dictionary argument. This streaming call on Claude Opus 5.6 states adaptive mode explicitly and marks where each kind of content block begins:

```python
with client.messages.stream(
    model="claude-opus-5-6",
    max_tokens=64000,
    thinking={"type": "adaptive"},
    messages=[{"role": "user", "content": "Analyze this problem"}]
) as stream:
    for event in stream:
        if event.type == "content_block_start":
            if event.content_block.type == "thinking":
                print("\n[Thinking...]")
            elif event.content_block.type == "text":
                print("\n[Response:]")
```

Each `content_block_start` event signals a new block, and `event.content_block.type` distinguishes a `"thinking"` block from a `"text"` block.